"My old notes don't line up with the agreement anymore," a paralegal student told her study partner. Early in 2024 she had outlined Anthropic's user agreement as a reading exercise, and when she returned to it later that year the layout looked different and the wording seemed plainer.

The likely explanation is the update to Anthropic's Consumer Terms of Service that took effect on April 15, 2024. In that update, Anthropic reorganized and simplified the Terms of Service to make them easier to understand, and it said it did so with some help from Claude. The Claude Help Center article "Terms of Service Updates" listed this change under the label "Enhanced clarity." The student should rebuild her outline from the updated text, keeping in mind that the same update also changed the definition of "Providers" and clarified terms on software updates and open source software.